Curators at a regional museum get an email whenever the agent starts describing a new batch of scanned objects. The developer wants that email to say what the job is and which stages it has, and she notices in testing that one long stage title stops mid-word.

In Claude Managed Agents (beta), a dynamic workflow run is a job started from a workflow the agent wrote, organized in phases. The `workflow_run.created` event carries the name and description of the run and of each phase, which is what the email needs. The event cuts names to 64 characters, and that explains the clipped title.

With the Python SDK, she catches the event on the session stream:

```python
for event in stream:
    if event.type == "workflow_run.created":
        print(event.workflow_run_id, event)
```

The event describes the run and its phases. It does not contain the workflow itself.